# Design note: taking the quickstart MCP App beyond localhost

**Context.** Claude's JavaScript quickstart MCP server listens at `http://localhost:3000/mcp` and has an MCP App, an interactive UI meant to appear inside a Claude conversation, attached to its `roll_dice` tool. Local requests show that the server advertises the UI, but nobody has seen it render yet.

**Host.** Testing in Claude Code can't answer the question, because Claude Code calls the tool as text and shows no UI. The test needs a host that supports MCP Apps, such as the Claude desktop app.

**Reachability.** Pasting the `localhost` address as a connector URL won't work. For servers added by URL, on claude.ai and in the desktop app, Claude connects from Anthropic's infrastructure across the internet. The server needs an address that is reachable from there: a tunnel while the UI is still changing, or a public HTTPS URL.

**Test procedure.**

1. Give the server a public HTTPS URL, or open a tunnel to it.
2. Add that URL in Claude as a custom connector.
3. Turn the connector on in a chat.
4. Ask Claude to roll dice and watch for the UI.

**Authentication.** The quickstart code lets anyone who can reach the server call its tools. Authentication must be added before the server is hosted for other people.

**Sandbox origin.** A host renders the UI's HTML in a sandboxed frame. Setting `ui.domain` lets conversations in Claude share a single sandbox origin. A UI that runs its own OAuth flow needs this. The dice UI only draws rolls and offers a **Roll again** button, so that requirement doesn't apply to it, but a later version that performs OAuth from within the UI would have to set `ui.domain`.